**Q: People in my department talk about working "agentically" with Claude. Isn't that just a fancier word for chatting?**

They are different ways of working. AI Fluency for Scientists, the beta course on Claude Academy, puts it this way: in a chat you direct every step, so the AI saves you time only while you are there. Working agentically means handing over a whole workflow and knowing whether you can trust what comes back. In "Learn to work agentically," you end up with a tested skill that does part of your work the way you would do it, along with an agent that reports on your field every week.